Hana, an accounts payable clerk, treats her Claude chats as a filing cabinet. When Claude hands her a reconciled spreadsheet, she leaves it in the conversation and comes back months later.

That habit is risky in the new unified Claude experience (Chat and Cowork unified), which her Enterprise organization uses. Almost all files, like documents or spreadsheets, that Claude gives a member in a conversation on or after October 8, 2026 are deleted with that conversation. This includes deletion under the organization's custom data retention period, not just deletion by Hana. The exception is a file that another conversation or project in the organization uses.

Files from before that date behave differently: they may remain after their conversation is deleted. For spreadsheets she needs later, Hana should keep her own copy rather than depend on the chat surviving.